**Response fields of List Message Batches**

The List Message Batches endpoint of the Claude API (`GET /v1/messages/batches`, beta reference) returns an object with four fields. `data` is an array of `BetaMessageBatch` objects. `first_id` is a string or null and gives the first ID in `data`. `last_id` is also a string or null and gives the last ID in `data`. `has_more` is a boolean.